**I need Claude to look at a few hundred product photos in one go. How do I keep the request body from becoming enormous?**

Upload the photos with the Files API and reference each by its `file_id`, which keeps the payload small. Shrink them first: even with the Files API, a request with many large images can fail before it reaches the 600-image count, so reduce dimensions or file sizes (by downsampling, for example) before uploading. In Python:

```python
import anthropic

client = anthropic.Anthropic()

with open("product-001.jpg", "rb") as f:
    file_upload = client.files.upload(file=("product-001.jpg", f, "image/jpeg"))

image_block = {
    "type": "image",
    "source": {"type": "file", "file_id": file_upload.id},
}
```

Amazon Bedrock and Claude Models on Google Cloud (Google managed) offer only base64 sources, and models with a 200k-token context window stop at 100 images.